Giving Claude Science (beta) to just the scientists in an organization with custom roles calls for a new role, because a change to an existing role affects all its holders. The admin assigns that role to a scientists-only group, and those members retain the permissions they already had. Any model or effort limits by role have to be repeated on the new role's **Models** tab, since it starts with every model the organization has. The role needs **Chat**, **Code execution and file creation**, and **Chat and Cowork unified**, all set in **Organization settings > Roles**.